# How to Start a `daily-production-report` Run

These are the opening steps that the `daily-production-report` skill, part of the Claude for Manufacturing plugin, gives Claude before it builds the morning production report.

**1. Find the plant setup.** Stay in the task's own folder and never `cd` into the plugin. Run:

```
python3 -I <this skill's folder>/../../shared/scripts/plant_setup.py find
```

Do its `setup_page_first` step, then read the profile at `profile_path` and any rate at `rates_path`.

**2. Run the lockout check.** This check finds the machines to lock out before anyone works on them. It happens on every run, ahead of step 1 of the report workflow. Run the script unless `morning-plant-pulse` already ran it in Chain 3, the overnight run:

```
python3 -I <this skill's folder>/../morning-plant-pulse/scripts/pulse_compute.py \
  --exports <export folder> --safety-only [--profile <profile_path>] [--diagnoses <folder of diagnosis records>]
```

Omit `--profile` when the report covers a site other than the profile's default. Outside Chain 3, never add `--out`.

**3. Put the safety lines first.** Copy the script's `safety:` lines word for word, without the prefix, to the top of both the reply and the page, even when the request picks sections. The script reads files only, so add a line above them for each other machine that a CMMS (maintenance system) connector or a diagnosis in the conversation puts on *The lockout list* or *Down or under repair*:

*Lock out <machine> before anyone works on it. Precaution, not a finding: <record> on <date> records "<its words>".*

**4. If the script cannot run or fails,** build both lists from all the records and write: *"Follow your plant's lockout procedure before anyone works on a machine. This is not a safety assessment, and a machine this report does not name is not cleared."*